**Permissions and safeguards in custom Claude for Android widgets**

Custom home screen widgets, which Claude builds in a chat on Android (beta on the Pro, Max, and Ultra plans), can reach beyond the device in two ways, and the two are governed differently.

*Direct access* requires consent. When a widget uses a connected app (a connector), Claude, or an outside website, it does nothing with them until the user taps "Allow" in the Claude app. That permission then holds even when the app is closed. Each widget is limited to one connected app.

*Access through a scheduled task* involves no such prompt. A task can combine content from several apps and can use most apps connected to Claude, including those connected later. Deleting the task ends the flow of new content. Deleting the widget removes the content from the widget, though copies may remain elsewhere, such as in the chat where it was made.

Several safeguards apply to what a widget does:

- **Changes** in a connected app normally follow a tap. A delete or similar action usually shows "Tap again" and runs on the second tap. In some cases the app shows the details and asks first, for example before sending an email or message, or when the widget also uses Claude.
- **Safety checks** let Claude inspect what a widget sends out, even between taps. They count toward usage limits.
- **Links** usually open only after the app shows the address and asks, but a link to an allowed site can open right away.

The home screen app displays the widget, so it can read the contents and press the buttons. The user is responsible for following the terms of each service, including limits on automated access. For some sites that ask for a credit, the widget's page names the data's source.